Can spans be silenced for a single Anthropic Python SDK client while an OpenTelemetry tracer provider stays registered? Yes: span creation can be switched off client by client. In the code below, `client` is a plain client whose Claude API calls are traced through the registered provider, and `quiet_client` has spans disabled because it was created with `open_telemetry=False`.

```python
from anthropic import Anthropic
from opentelemetry import trace
from opentelemetry.sdk.trace import TracerProvider

trace.set_tracer_provider(TracerProvider())

client = Anthropic()
quiet_client = Anthropic(open_telemetry=False)
```